Which model was used, which prompts were given, and what did not work are three things recorded for each demo that the Anthropic DevRel team shares in its GitHub repository anthropics/claude-code-playground. The model named is limited to publicly available models only. This consistency comes from a shared template, `_template/README.md`, which all entries in the repository's `demos` directory follow, and each demo sits in a folder of its own.